**Q: Besides drafting, what else changed skeptics' minds about Claude at Jamf?**

Heavy document loads did. In Anthropic's case study on Jamf's Claude Enterprise rollout, they rank a close second to communications drafting as a trigger for converting skeptical employees. The people affected were employees handling compliance reviews or policy research. When they saw Claude process a 40-page document in seconds, the case study reports, the conversation shifted quickly. Jamf had also found Claude's context window, the amount of material it can take in at once, significant for use cases involving large documents and technical content.